The `today` key of `pulse_model.json`, in the morning-plant-pulse skill of Claude for Manufacturing, describes the production day. Each part's `status` serves as its label: `comparable`, `not comparable, unit conflict` (no variance is shown), `held out` or `no output recorded`. When a component of OEE (overall equipment effectiveness), meaning availability, performance or quality, is null, it is reported as not computable with its `why_not`, never as 1.0. In the related `periods` key, a day whose output for a part is an unresolved duplicate is left out of that part's day, week (Monday to Sunday, to date) and month (1st to the day) totals.